**Moving the vulnerability detection agent from canary.c to a real repository**

Running the Claude Cookbook's vulnerability detection agent against real code requires, first of all, authorization to assess that code. The tutorial, dated April 22, 2026 and written for the Python Claude Agent SDK, ships a self-contained `canary.c` with planted bugs so that nobody has to touch production code while learning. Once you have permission, swap the sample directory for a checkout of the repository. The setting that carries that path is `cwd` on `ClaudeAgentOptions`.

```python
from pathlib import Path
from claude_agent_sdk import ClaudeAgentOptions

TARGET_DIR = Path("/path/to/authorized/repo")

options = ClaudeAgentOptions(
    model="claude-opus-4-7",
    cwd=str(TARGET_DIR),
    allowed_tools=["Read", "Grep", "Glob"],
)
```